Leaving your desk doesn't have to mean losing the MCP servers, tools, project configuration and files set up on your computer. All of them remain usable from a phone, tablet or another computer's browser when the Claude Code session keeps running on your machine and you connect to it remotely. In the browser at claude.ai/code, you can even type `@` and get autocomplete suggestions for file paths in your local project. Claude Code provides this through Remote Control.